**Listing filenames is tedious. Any harm in running `ant apply .` from my repo root to sync my Claude Managed Agents definitions?**

Yes, it can create resources you never meant to create. When `ant apply` receives `.` or any directory, it walks the tree and creates everything that looks like a Managed Agents resource. If the repo also contains a Claude Code plugin, for instance, that plugin's `agents/*.md` and `skills/*/SKILL.md` files get swept in, even though you may never have read them. Pass the exact files that define your agent and its sandbox environment:

```sh
ant apply agents/<name>.md environments/<name>.yaml
```

Adding `--dry-run -v` first shows the plan, so you can check that only your files appear in it.